Chess Analysis, a plugin in the Claude marketplace, is not limited to complete games. Its main use is reviewing a finished chess game, with Claude having the Stockfish engine check every move, but it also handles positions and puzzles. The listing gives the limit in these words: "Up to twelve positions or puzzles in one PDF work too."